**How to Get a First Answer from Windsor.ai for CRM**

These steps apply to Windsor.ai for CRM, a Claude marketplace plugin for reporting on and updating a CRM (customer relationship management system) from Claude through Windsor.ai. It works with HubSpot, Salesforce, Pipedrive, GoHighLevel, Zoho CRM and ActiveCampaign.

1. **Add the plugin.** Its marketplace listing carries an "Add to Claude" button. The plugin includes a connector called Windsor Crm, which connects to mcp.windsor.ai.

2. **Sign in and connect a CRM.** The crm-get-started skill exists to set up the plugin and bring the user to a first answer. It covers signing in to the Windsor.ai CRM MCP server, and it handles connecting or reconnecting any of the six supported CRMs.

3. **Run a first command.** The following slash command returns recent lead activity:

```
/new-leads
```

Its output lists the new leads and contacts of the last 7 days, with source, owner and stage. It also shows which leads have had no follow-up yet.

4. **Move on to wider analysis.** Questions about CRM performance belong to the crm-insights skill. It reports, ranks, compares and trends performance through Windsor.ai, and it does so across HubSpot, Salesforce, Pipedrive, GoHighLevel, Zoho CRM and ActiveCampaign.

If a CRM later needs to be reconnected, crm-get-started from step 2 is the skill that covers it.